On Monday a marketing coordinator finds that a campaign brief is no longer in the folder where she left it. Nobody on the team remembers touching it. Her administrator, Lucas, queries the Claude Compliance API:

```
GET /v1/compliance/activities?activity_types[]=claude_artifact_moved
```

`claude_artifact_moved` records an artifact going into a folder, out of one, or from one folder to another. It covers moves by the owner and by other people, and it applies whether or not a folder is shared.

An empty result does not prove that the brief stayed in place. When an artifact leaves its folder as part of some other event, such as its own deletion or the erasure of an account, the departure might not be recorded as a move. If Lucas finds nothing, he looks for such an event next.